The setting that controls when Claude asks before acting doesn't use the same labels everywhere. At the bottom of the message box on web or desktop in unified Claude, you see **Auto** and **Manual**. Open the Claude app on iOS or Android, Claude Cowork, or the admin settings, and the same two permission modes appear under longer names: Auto is called **Automatically approve**, and Manual is called **Manually approve**.